Change into the project's folder, then start the program: that is how a developer aims Anthropic's Python orchestration mode example (Claude API, `claude-opus-5-6`) at real code. Its bash tool runs commands in the launch directory, with no sandbox and with every permission the launching process has:

```python
WORK_DIR = os.getcwd()
```

One setting overrides this. An automated test harness needs a disposable workspace, so the example can create a temporary directory containing `sample.py`, a short Fibonacci script, and delete it on exit. The environment variable `DOC_TEST_MODE` triggers the swap and should stay unset for ordinary runs.